Claude, Anthropic's AI model, can process mathematical equations and perform calculations. A person can give it an equation or a numerical problem and have it work on the math. That ability comes with a caution for two kinds of work: calculations that are complex, and calculations that are mission-critical. In either case, the result from Claude should be verified separately, either with specialized mathematical software or by manual methods, such as working the problem through by hand.